Requests aren't worth debugging against a complicated backend, decides the developer of a tailoring shop's alterations tracker. She wants a trivial stand-in so she can test the connection on its own.

MCP tunnels on Claude Platform (research preview) provide a minimal Python sample MCP server for this. She saves it as `mcp-tunnel/hello_server.py`:

```python
from mcp.server import MCPServer

mcp = MCPServer("hello-server")


@mcp.tool()
def hello(name: str = "world") -> str:
    """Say hello to someone."""
    return f"Hello, {name}!"


if __name__ == "__main__":
    mcp.run(transport="streamable-http", host="0.0.0.0", port=9000, stateless_http=True)
```

It has one tool, `hello`, and listens on port 9000. She appends it to `docker-compose.yaml` as a service, which installs the `mcp` package before starting the script:

```yaml
hello-mcp:
  image: python:3.13-slim
  working_dir: /app
  volumes:
    - ./hello_server.py:/app/hello_server.py:ro
  command: sh -c "pip install --quiet mcp && python hello_server.py"
  restart: unless-stopped
```

The proxy route `echo: http://hello-mcp:9000` targets it.